**Q: How does an employment-legal termination review end?**

It ends with a next-steps decision tree. The termination-review skill in Anthropic's employment-legal plugin instructs Claude to close with the tree described in the `## Outputs` section of the plugin's CLAUDE.md configuration file, with options customized to what the review just produced. There are five default branches: draft the X, escalate, get more facts, watch and wait, and something else. The skill calls these "a starting point, not a lock-in," so they can be adapted to the case at hand. Choosing among the branches is left to a person: "The tree is the output; the lawyer picks."